**Exception class: what it predicts about the walk**

The exception class, in an eval-driven Claude model × effort cost search, is the set of workloads that are input-heavy, single-shot and effort-flat. Effort-flat means little sensitivity to the effort setting. Per-token price dominates the cost of these workloads. The staircase walk, which steps down a model tier on a pass and toward higher effort on a fail, still enters at its usual cell, the highest cost-plausible new-generation tier at low effort. From there it is expected to descend the tiers quickly, so repeat runs are budgeted for the bottom rows.